**The session event stream request**

This request carries messages from Anthropic to a session on a Claude Code self-hosted runner (self-hosted environments are in public beta on Team and Enterprise plans):

```text
GET https://api.anthropic.com/v1/code/sessions/<session-id>/worker/events/stream
```

Its content type is `text/event-stream`. A proxy between the runners and Anthropic must pass the response through as it arrives, without buffering, and let it stay open, which can last up to an hour. If the proxy has an idle timeout, keep it well above 15 seconds, since by default Anthropic sends a keep-alive at least that often.